**A certificate that lists hostnames individually**

Imagine a Claude Enterprise MCP tunnel whose proxy uses a server certificate naming only specific hostnames. Adding a route called `docs` introduces a hostname that needs coverage, so the certificate must be renewed with one that also includes it. This holds for every non-wildcard type. The renewal is unnecessary when the proxy has the kind of certificate that the tunnel's setup component provides, namely a wildcard certificate, which covers a new route's hostname.